**Worried that forbidding resizes in Claude also disables rotation fixes for phone photos. What stays on, and what limits remain?**

Orientation correction stays on. Setting `"transformations": { "oversized_image": "error" }` on an image block changes what happens to an image that would be resized, while padding, format conversion and orientation correction proceed as usual. The padding never discards any content.

The hard limits also stay in force as separate rejections: 8,000 px on the longest side, and a stricter per-image limit on requests that contain many images. The `oversized_image` setting never lets an image past either of them.